**Grading tokens are part of the bill**

An eval for a Claude API app calls the app's model for each case and then asks a judge model to grade the answer. Counting only the first kind of call understates the price of a pass. Both kinds go into the token total, and the total covers every case. The numbers should be recorded ones: a recent results file has them, and a small sample run produces them if the eval has no results yet. In either situation the values to sum are the `usage` fields.